**Q: Scriptable way to find which Claude Code version a Claude Desktop release bundles? I manage SSH hosts.**

Fetch the one-line version file. Claude Desktop v7.37095.0 (2026-11-24) added a file holding each release's bundled Claude Code version, so that administrators of SSH hosts can read it from a script. Files exist from release 6.28899.2 on, at this address:

```
https://downloads.claude.ai/releases/win32/x64/<desktop-version>/claude_code_version
```

Replace `<desktop-version>` with the Desktop release number:

```bash
curl https://downloads.claude.ai/releases/win32/x64/7.37095.0/claude_code_version
```

That release bundled Claude Code 2.1.331. The `win32/x64` part of the path doesn't restrict you to Windows, because every platform's file says the same. The release notes listed this addition among the changes for third-party (3P) deployments.